The `mcp_servers` field declares MCP servers on an agent in Claude Managed Agents (beta, `anthropic-beta: managed-agents-2026-04-01`). It is an array at the top level of the `POST /v1/agents` body, next to `name`, `model` and `tools`. The entry below gives a `type` of `url`, a `name` and the server's `url`. Authentication does not go in this declaration, because credentials belong in a vault that the session attaches.

```json
{
  "name": "MCP Agent",
  "model": "claude-opus-5-6",
  "mcp_servers": [
    { "type": "url", "name": "my-tools", "url": "https://my-mcp-server.example.com/sse" }
  ],
  "tools": [
    { "type": "mcp_toolset", "mcp_server_name": "my-tools" }
  ]
}
```